Sending an app's own audio, such as a PCM file, through the Zoom Video SDK on Linux is done with a virtual mic. The app keeps the `IZoomVideoSDKAudioSender*` passed to `onMicInitialize`, transmits through it from `onMicStartSend`, overrides `onMicStopSend`, and clears the pointer to `nullptr` in `onMicUninitialized`. These four callbacks, shown in the Zoom plugin's Linux guide, belong to the interface `IZoomVideoSDKVirtualAudioMic`.

```cpp
void onMicInitialize(IZoomVideoSDKAudioSender* sender) override {
    sender_ = sender;
}
void onMicUninitialized() override { sender_ = nullptr; }
```